**`plugin.scope` on `claude_code.plugin_loaded`**

`plugin.scope` is an attribute of `claude_code.plugin_loaded`, the OpenTelemetry event that Claude Code logs once per enabled plugin at session start. It gives the plugin's provenance category, meaning the class of origin the plugin belongs to. There are five values: `"official"`, `"community"`, `"org"`, `"user-local"` and `"default-bundle"`. How the plugin came to be enabled is reported separately, in `enabled_via`.